**A forwarded link and a typed email address**

Ahmed's Model Context Protocol (MCP) server sends users a link for connecting a calendar account. A tester forwarded the link to a colleague, who completed it. Ahmed's planned fix is to have the MCP client ask for an email address and trust whatever comes back.

That fix does not meet the rules for URL mode elicitation, the mechanism where a server directs a user to a URL in the browser. Under MCP proposal SEP-1036 (created 2025-07-22, status Final), servers must verify that the user completing a URL elicitation is the same user who initiated the request, and this check must not rely on untrusted input, such as user input, from the client. The proposal instead has servers bind elicitation state to authenticated user sessions.

Since SEP-1036 is a historical record, Ahmed should also consult the current MCP specification.